Two requests reach a billing specialist on the same morning. A customer has agreed to change the terms of an existing deal, and a supplier has granted a credit that should now be used. Neither job means adding a fresh record or removing one, so she asks whether Claude can handle changes like these in Rillet, the ERP system that holds her company's general ledger. The Rillet plugin in the Claude marketplace lists two tools beyond its create and delete tools. The first, `amend_a_contract`, amends a contract, which fits the changed deal. The second, `apply_vendor_credit`, applies a vendor credit, which fits the supplier's case. Both differ from their neighbors in the tool list, `create_a_contract` and `create_a_vendor_credit`, which make new records.